What executes on an auto mode retry in Claude Code is exactly what the server reviewed, with no further rewriting by a hook. This holds when Claude's next response repeats a hook's changed input exactly, after a denial reading "a hook changed this call's input after auto mode reviewed it" (seen in interactive terminal and VS Code sessions connected directly to the Anthropic API). Denying the call or routing it to the permission prompt remains possible. The part that gets discarded is the `updatedInput` field returned by the `PreToolUse` hook.